**We got an agent prototype working in a few days. I'm assuming production is still a long way off, and mostly for reasons that aren't the agent code. Does that match what Anthropic's engineers see?**

It does. Anthropic's forward deployed engineering (FDE) team, writing in December 2026, says an enterprise team can build a working agent prototype in days, but reaching production takes much longer, especially in regulated industries. In the team's experience, most of that time goes to the work around the agent rather than the agent itself. The team gives three examples: access to the systems the agent reads from and writes to, time from subject matter experts to review whether its outputs are right, and sign-off from the risk and compliance stakeholders who own the outcome if something goes wrong.